A data engineer named Tomás wants a language model to review each message he submits in Claude Code, and he wonders what the smallest working setup is and how the model will see the event's details.

He needs a prompt hook, a Claude Code hook that asks an LLM for a decision. Only two fields are required. `type` must be `"prompt"`, and `prompt` holds the text sent to the LLM. Inside `prompt`, `$ARGUMENTS` is a placeholder for the hook input JSON, the context Claude Code supplies about the event, so Tomás chooses where that data appears:

```json
{
  "hooks": {
    "UserPromptSubmit": [
      {
        "hooks": [
          {
            "type": "prompt",
            "prompt": "Input: $ARGUMENTS. Block any request to drop a production table."
          }
        ]
      }
    ]
  }
}
```

Leaving out `$ARGUMENTS` does not hide the data from the model. In that case Claude Code appends the input JSON to the prompt.